Status codes 502, 503, 504 and 529 from the Compliance API are handled like a transient 500: retry with exponential backoff, starting at 1 second and doubling up to 60 seconds. Four kinds of 503 fall outside that rule:

- A small set of local session 503s (local sessions run on users' machines), which depend on an organization's settings or encryption key rather than load.
- A 503 whose `error.details.error_code` is `deletion_not_run` and that carries `x-should-retry: false`.
- A 503 with the code `organization_data_location_unknown`.
- A Security posture 503, which can keep recurring for one organization.